A developer at a property-management firm is configuring a maintenance agent with Claude Managed Agents. A colleague set up the connection to the ticketing server last week, yet it is missing from the dropdown. The developer considers making a duplicate and assumes each project gets its own allowance.

The connection is an MCP tunnel, and on Claude Platform tunnels are created in a workspace, the unit that separates projects or teams. The Claude Console **MCP tunnels** list shows only tunnels in the current workspace, and so does the MCP server picker for Claude Managed Agents. The first check is whether the Console is on the workspace where the colleague created the tunnel.

The allowance works differently from the visibility. The cap of 10 active tunnels applies organization-wide, so a duplicate in another workspace counts toward the same 10.